**We do a lot of data cleanup, so I'm curious how the data person at Montgomery County Food Bank reacted to Claude Fable. I heard she felt it went beyond simply answering what she asked. True?**

That is how she described it. Stephanie Arend, Data Analytics Manager at Montgomery County Food Bank, said in Anthropic's case study that Claude Fable felt like the first model that didn't just respond to a question or task with an answer. In her words, it gave her "a runway to bigger ideas and angles I hadn't even considered." She called this what surprised her most about the leap forward with Fable. Arend had worked with Claude Fable on matching records across the food bank's donor, email and volunteer platforms.